Diego is moving a recipe-summarizing job from Amazon Bedrock to Microsoft Foundry. He has swapped the address and the credentials, and his config still names the model as `anthropic.claude-opus-5-5`. Should that string travel over unchanged?

It should lose its first part. Both platforms name the model in the JSON body of a Claude Messages API request, but Anthropic's examples spell it differently. Amazon Bedrock uses the `anthropic.` prefix, as in `"model": "anthropic.claude-opus-5-5"`. Microsoft Foundry uses the plain model ID, with no prefix:

```json
{
  "max_tokens": 1024,
  "messages": [{"content": "Hello, world", "role": "user"}],
  "model": "claude-opus-5-5"
}
```

Diego edits the config value to `claude-opus-5-5` and posts this body to `https://$ANTHROPIC_FOUNDRY_RESOURCE.services.ai.azure.com/anthropic/v1/messages`.